**Worked example: mixing a vocal with accompaniment using Song Generator**

Suppose a singer has two pieces of audio: a recording of her own voice and an accompaniment track. She has added Song Generator, a Claude marketplace plugin made by MegaScenes, and asks Claude to combine the two and adjust the levels.

Her request matches the purpose of `vocal-accompaniment-megascenes`, the skill that ships with the plugin. The skill's description reads: "Use when the person wants to mix their own voice recording with accompaniment audio and adjust levels: create the finished file with MegaScenes and give them its file link."

That description sets out two actions for Claude:

1. Create the finished file with MegaScenes.
2. Give the singer the link to that file.

Alongside the skill, the plugin includes a connector called Song Generator Megascenes, which connects to megascenes.com. According to the plugin's listing, the mix is saved in the person's MegaScenes library, so the singer ends up with a stored file and a link to it.

Now change the example. The singer has no recordings and types only a description of a tune she would like to hear. Song Generator does not cover this case, because the plugin is a vocal arranger and does not create music or speech from a prompt. It works on a voice recording and accompaniment audio that belong to the person.